# Decision Guide: Inviting, Messaging and Notifying from a Zoom App

Which Zoom Apps SDK (`@zoom/appssdk`) method to call depends on who or what the app is trying to reach. The Zoom plugin's API reference spreads these methods over three categories: Meeting Action, Communication and UI.

**Reaching people in the meeting (Meeting Action APIs)**

- For particular participants, use `sendAppInvitation`, which takes an array of `participantUUIDs` and an `action`.
- For everyone, call `sendAppInvitationToAllParticipants()`.
- For the meeting's owner, call `sendAppInvitationToMeetingOwner()`.
- To bring up the invitation dialog, call `showAppInvitationDialog()`.
- To share the app, call `shareApp()`.

Only the first of these five is shown with options:

```javascript
await zoomSdk.sendAppInvitation({ participantUUIDs: ['uuid1'], action: 'open' });
```

**Reaching another instance of the app (Communication APIs)**

When instances in the main client and in the meeting need to be linked, `connect()` connects to other app instances. `postMessage` carries data in a `payload` field, which is passed as a string built with `JSON.stringify`, not as a bare object. In this example `{...}` is a placeholder for the data.

```javascript
await zoomSdk.connect();
await zoomSdk.postMessage({ payload: JSON.stringify({ type: 'update', data: {...} }) });
```

**Changing what appears in the interface (UI APIs)**

- To display a notification, pass `title`, `message` and `type` to `showNotification`; `'info'` is one example of a type.
- To expand or collapse the app, call `expandApp` with the action `'expand'` or `'collapse'`.
- To open a link, give `openUrl` an object with a `url`, as in `{ url: 'https://example.com' }`.